**The research summary waypoint**

The clinical-trial-protocol skill, published by Anthropic in the healthcare plugin of the anthropics/healthcare GitHub repository, uses a modular waypoint-based architecture, and an interrupted workflow can continue from any step. A waypoint is a file that records the results of a step. The research step produces `waypoints/01_clinical_research_summary.json`, which runs to about 10-15KB, and it adds regulatory information to `waypoints/intervention_metadata.json`.

Part of the material behind the summary comes from published protocols of other trials. Claude is told to extract how each protocol is structured, how its endpoints are defined and how its inclusion and exclusion criteria are organized, as well as its statistical analysis plan, visit schedule and safety monitoring.

Analysis then turns the research findings into actionable insights in five categories. Population describes disease severity, age ranges and the common inclusion and exclusion criteria. Duration gives the treatment period, the follow-up and the total. Sample size reports powering considerations and the range seen by phase or study type. Endpoints lists primary and secondary endpoints with their timing and measurement methods. Study design identifies the most common design along with blinding, comparators and phases.

A data retention rule decides what reaches the file. Three things are kept: the top 5-10 similar trials in structured summary form, the key FDA regulatory pathway information from the earlier regulatory research, and the recommendations on design and endpoints. Full trial details that go beyond the summary are dropped.